Claude Code, Anthropic's agentic coding solution, had reached 50% adoption "across the org" at Brex as of Anthropic's October 30, 2025 article "How Brex improves code quality and productivity with Claude Code." Sumeet Marwaha, Brex's Head of Data & Analytics, hoped to reach 100% adoption by month's end. The 100% figure was his hope at the time, not a reported result.